The Claude Compliance API, which programmatically pulls activity feed events, chat data, and file content, is available to two groups: Enterprise plan organizations, and Claude Platform customers in Claude chats. An exception applies to organizations on Anthropic's dedicated government deployments. Claude for Government is one such deployment, and organizations on these deployments use a separate Compliance API.